A hotel chain runs three Claude Sonnet 5.6 jobs: tagging guest messages by topic as they arrive, answering front-desk questions, and untangling overbooked weekends. All three currently reason to the same degree, which is too slow for the tagging and too thin for the overbookings.

With adaptive thinking, Claude determines per request whether to think, and the effort level sets how readily it does so. Three levels match these jobs:

- `low`: Claude thinks as little as possible and skips thinking where speed matters most. This fits the tagging.
- `medium`: Claude thinks a moderate amount and can skip thinking on routine questions. This fits the front desk.
- `high`: Claude thinks on most requests that gain from it, and deeply on complex ones. This fits the overbookings.

None of the levels guarantees a thinking block, so each job's code handles responses with and without one.